A cleanup script at a home-insulation installer wipes one-off credentials as soon as a job exits. For the quoting tools' certificate swap, that timing is too early.

The company's Claude Enterprise MCP tunnel has a certificate authority (CA) that the setup component created. Replacing it needs a setup token, which an Owner creates for the tunnel under **Setup tokens**. Keep that token until the tunnel passes a test with a tool call, since a failed setup or an unchanged CA fingerprint means running setup again.

After the test passes, have an Owner revoke each setup token that you got for this replacement, under **Setup tokens**, unless it's already revoked. On Helm, also delete any `tunnel-setup` Secret, using your install's name if it isn't `mcp-tunnel`:

```bash
kubectl -n mcp-tunnel delete secret tunnel-setup --ignore-not-found
```